**Q: I want one maximum effort level on a model for everyone in our Claude Enterprise org. Do I need to go edit each custom role that's set higher?**

You don't have to touch the roles. In Organization settings > Models, find the model under Model access, click its effort level dropdown, select the maximum level, and click "Save." That organization-wide cap on computation per response applies to every member. Any custom role with a higher effort cap for that model has its cap lowered to match the new organization cap. Members then see only effort levels at or below the cap in their model menu. Some models don't support effort level settings.